**Right account, right region, dialog's file, command pasted untouched. "Anthropic could not assume the verify role" persists. What's left?**

Look at your AWS organization policies. When you connect an Amazon S3 bucket as customer-owned storage for Enterprise Frontier Safeguards (EFS, beta), and both the AWS deployment and the **Connect storage** command check out, the next suspect is an organization policy that blocks Anthropic. One policy refusing Anthropic is enough to produce every failed check that **Test setup** shows, so several failures can share that single cause. If a policy is responsible, leave the CloudFormation or Terraform setup files as they are, since they need no edits. Fix the policy, run the test again, and tell your Anthropic account team if it still fails.